**Q: One of our MCP servers asks the user questions partway through a tool call. Can Claude Code hooks see the question, or the answer before it goes back?**

Both moments have an event. A request from an MCP server for user input is called an elicitation. In Claude Code, the `Elicitation` hook event fires when an MCP server requests user input during a tool call. The `ElicitationResult` event fires after the user responds to that elicitation, before the response is sent back to the server.

Both events are nested inside MCP tool execution. Attach to `Elicitation` to act when the request arrives, and to `ElicitationResult` to act once the user has answered but the server has not yet received the response.